When a Terraform run against Claude Managed Agents on Amazon Bedrock halts, the shell's environment variables are worth inspecting. With `platform = "bedrock"`, the beta Anthropic Terraform provider requires Terraform to run as an IAM role and not as an IAM user. Separately, one exported variable is enough to stop it. That variable, which has to be unset before the run, is `AWS_BEARER_TOKEN_BEDROCK`.